**My search tool returned a link, and I thought that was enough for web fetch**

*As I understand it, the agent can fetch any URL that has shown up in the session. My custom tool puts URLs in its results, so those are covered, right? This is Claude Managed Agents with async tools.*

Don't count on it. Web fetch is supported in a session with async tools, but a URL inside a custom tool's result might not count as a URL that appeared in the session. When the agent has to fetch one of those links, confirm that it's a URL you expect and send it in a `user.message` event. Claude Managed Agents is in beta, under the `managed-agents-2026-04-01` beta header.